**Self-signed root CA as the new signer for an MCP tunnel server certificate**

A self-signed root certificate authority (CA) is what you create when replacing the CA of a server certificate that you supplied to a Claude Enterprise MCP tunnel. You make it in your own certificate system, and it has to satisfy every one of the tunnel's CA certificate requirements. Dedicate it to the tunnel. Its certificate is saved under the name `ca.crt`, in a new directory, before an Owner helps you add the CA to the tunnel.